Halfway through a hand-written `while True` loop, the developer of a podcast-editing service realizes how much is left: ask Anthropic for pending jobs, route each one, run the agent's commands on her server, repeat.

The Anthropic SDK already ships that loop for self-hosted environments in Claude Managed Agents, where tools execute on the developer's own infrastructure. `EnvironmentWorker` is the primary path. It wraps polling the work queue, dispatching the work and executing the tools. Its `.run()` method is the always-on form and keeps looping until it is cancelled.

In Python the class comes from this import:

```python
from anthropic.lib.environments import EnvironmentWorker
```

She constructs it with an async client, `environment_id`, `environment_key` and `workdir`, then starts `worker.run()`. If she prefers a command to a program, the CLI alternative is `ant beta:worker poll`.